**Out of time is not wrong**

Giving a zero to an attempt that hit its total-time limit would count a plumbing failure, such as a hung stream, as a model failure. An eval harness for a Claude API app should give that attempt no grade and keep it out of `results.jsonl`. When the wall-clock ceiling for the case fires, the attempt is logged as a timeout in the `errors.jsonl` sidecar.